**Full-resolution image cost on Claude Opus 5.6**

A full-resolution image can take about three times as many tokens on Claude Opus 5.6 as on Claude Opus 4.6, Claude Opus 4.5 or Claude Opus 4.1. High-resolution image support is automatic, so the increase can appear without any edit to the request. When a task doesn't benefit from the added detail, downsample the image before you send it.